**A token count that does not shrink**

Elena, a backend developer on a customer chat product, wants to know how small a long conversation will be after Claude summarizes it. She sends it to the token counter with the summarizing option turned on, and the number matches the one she gets with the option off.

That is expected. In the beta Messages API, the `compaction` parameter on `POST /v1/messages` summarizes the conversation in `messages` and returns only a `compaction` block. The token counting endpoint, `POST /v1/messages/count_tokens`, accepts `compaction` but ignores it. The count it returns is for the conversation in `messages` as sent. Elena can leave the parameter in the body without being rejected for it, but she should read the result as the size of the conversation she submitted, not as a preview of the summary's size.